To give a Claude Managed Agents session a definition of done that gets graded (an outcome), you send an event to an ordinary session. No outcome parameter exists on `sessions.create()`. This Python SDK call uses the beta sessions API, where `session` was already created normally and `RUBRIC_MD` is a Markdown string of criteria:

```python
client.beta.sessions.events.send(
    session_id=session.id,
    events=[{
        "type": "user.define_outcome",
        "description": "Build a DCF model for Costco in .xlsx",
        "rubric": {"type": "text", "content": RUBRIC_MD},
    }],
)
```

The event type that carries the outcome is `user.define_outcome`.